The Web Video SDK, as described by the Zoom plugin's `build-zoom-video-sdk-app` skill in anthropics/knowledge-work-plugins, is the JavaScript/TypeScript version of Zoom Video SDK. Its guide is `web/SKILL.md`. Two example files come with that guide: `web/examples/react-hooks.md` covers the official React hooks library, and `web/examples/framework-integrations.md` covers integration patterns for Next.js and Vue/Nuxt.